Kenji, a mobile developer, has a homemade `/ship` skill that prepares app store notes. He wants it to work again, yet he still relies on Claude Code's built-in `/steward` to have Claude follow up on pull requests that are already open, so he can't switch off both commands.

Claude Code can turn off the built-in `/ship` alone. Its name in settings is `ship-local`, so Kenji adds this entry under `skillOverrides` in a settings file:

```json
"ship-local": "off"
```

This requires Claude Code v2.1.333 or later. If he has a `skillOverrides` entry that turns off his own skill, such as `"ship": "off"`, he removes it first. After saving the change, he restarts Claude Code.